**Which media_type for a .jpg sent to Claude?**

*My file ends in .jpg, so I assumed the media type is "image/jpg". Or can I leave it as "image/png" from the example I copied?*

Use `"image/jpeg"`. In the Claude Cookbook transcription examples for the Anthropic Python SDK, the `media_type` field inside a base64 image block's `source` follows the file's format. Files ending in .png are sent as `"image/png"`, while both .jpg and .jpeg files are sent as `"image/jpeg"`. For a .jpg, the block looks like this, with `base64_string` holding the encoded file:

```python
{
    "type": "image",
    "source": {
        "type": "base64",
        "media_type": "image/jpeg",
        "data": base64_string,
    },
}
```

The recipe's `vehicle_form.jpg` and `org_chart.jpeg` both use that value.